**Q: Am I right that Jamf bought Claude Enterprise through AWS, and that the reason had to do with purchasing and billing?**

A: Yes on both counts. Jamf, which manages and secures Apple devices for more than 70,000 customers, procured Claude Enterprise via AWS Marketplace. Anthropic's case study gives two reasons for that choice: accelerated procurement cycles and consolidated billing. The purpose of buying this way was to let Jamf's teams access Claude Enterprise capabilities sooner. This purchase covered the employee-facing tool. For programmatic work, Jamf separately chose Claude on Amazon Bedrock as its API layer for embedded automation.